**We're using the Firecrawl plugin in Claude Code. Which command do I reach for to look something up online, and which one lists what pages a site has?**

For looking something up, use `/firecrawl:search`. It searches the web and returns scraped results. For listing a site's pages, use `/firecrawl:map`, which discovers all URLs on a site and so shows you the site's structure.

```
/firecrawl:search
/firecrawl:map
```

The two start from different places: search begins with a question about the web at large, while map begins with one site and reports the addresses it contains.